An admin searching Cloud Audit Logs for the subject of a new Claude Tag agent may find nothing, because Google leaves the relevant logging off by default. For a Google Cloud identity connected through federated agent access, the logging has to be enabled for the Security Token Service API and also for whichever API Claude is calling, and Claude then has to send its request once more. The setting to turn on for both APIs is Data Access audit logs.